**Q: What does Zoom's Smart Summary produce, and how does my Windows app hear about what it's doing?**

Smart Summary produces AI-generated meeting summaries that capture key points, action items and decisions. In the Zoom Meeting SDK for Windows, it is reached through `IMeetingAICompanionSmartSummaryHelper`. To receive its events, an app subclasses `IMeetingAICompanionSmartSummaryHelperEvent`, overrides the callbacks, and registers an instance on the helper with `SetEvent`. The Zoom plugin's example in Anthropic's knowledge-work-plugins repository names its subclass `SmartSummaryEventHandler`, shortened here to one callback:

```cpp
class SmartSummaryEventHandler : public IMeetingAICompanionSmartSummaryHelperEvent {
public:
    void onSmartSummaryStateNotSupported() override {
        // Meeting doesn't support smart summary
    }
    // other callbacks omitted
};

SmartSummaryEventHandler summaryHandler;
summaryHelper->SetEvent(&summaryHandler);
```

The variable `summaryHelper` is the pointer returned by `GetMeetingAICompanionSmartSummaryHelper()`.